# Editing a README: three corrections about Claude Managed Agents cloud environments

A developer documents a small Python tool that creates a cloud environment, the reusable sandbox configuration for Claude Managed Agents sessions. The README shows this call from the Python SDK:

```python
environment = client.beta.environments.create(
    name="python-dev",
    config={
        "type": "cloud",
        "networking": {"type": "limited", "allow_package_managers": True},
    },
)
```

The code is fine, but three sentences around it need rewriting.

**Draft:** "This is a standard API feature, so no special header is involved."
**Revised:** "Requests that use cloud sandboxes must include the beta header `managed-agents-2026-04-01`. No other beta header is listed as required for cloud environments."
The draft misses what a beta header does. It gives access to experimental features and new model capabilities ahead of their arrival in the standard API, and cloud environments are still reached that way.

**Draft:** "Cloud sandboxes are beta only for older models."
**Revised:** "Cloud sandboxes are in beta regardless of the model."
Moving the agent from `claude-sonnet-4-6` to `claude-sonnet-5-6` leaves the status unchanged.

**Draft:** "The feature exists on the Claude API alone."
**Revised:** "Cloud sandboxes are offered in beta on the Claude API and on two further platforms: Claude Platform on AWS and Claude Models on Google Cloud (Anthropic managed)."

The README can keep its note on networking. This example uses `limited` networking with package managers allowed, which lets the sandbox reach package registries and code hosts. Other hosts have to be added to `allowed_hosts`.